The Ideal Customer Profile guide in the lead-finder skill of Anthropic's Small Business plugin holds that the counter-pattern matters as much as the pattern. The pattern describes a business's best customers, and the counter-pattern describes its worst. As an example, the guide says that a finding such as "Anyone under 10 employees churns inside a year" saves more money than any targeting criterion.